**Q: My company has its own LLM gateway. How do I point the anthropics/commerce-agents `ShoppingAgent` at it, and what does the gateway have to support?**

Construct `AsyncAnthropic` with the gateway's `base_url` and an `auth_token`, then pass it as the agent's `client`. The repository's deployment guide states the requirement for the gateway: it must serve `/v1/messages` with SSE streaming. The guide's gateway example passes no `config` argument, and gateways take the same model ids as the Anthropic API, such as `claude-sonnet-5-5`.

```python
from pathlib import Path

from anthropic import AsyncAnthropic
from shopping_agent_runtime import ShoppingAgent

common = dict(backend=your_backend, skills_dir=Path("shopping-agent/skills"))

agent = ShoppingAgent(
    **common,
    client=AsyncAnthropic(base_url="https://llm-gateway.internal.example", auth_token="your-token"),
)
```